**Our dashboard groups `model_binding_mismatch` with "history was edited" alerts. Same bucket?**

Split them. Preserved thinking on the Claude API runs two checks on a replayed `thinking` block. The model check comes first and asks whether the current model reads blocks from the model that produced this one. A change of `model` triggers it, and `model_binding_mismatch` is how it is reported. The prefix check then asks whether the preceding conversation is unchanged, and it does not compare `model`.

So that value points to your routing, not to an edited transcript. As observed on 2026-09-03 with `claude-opus-5`, `claude-opus-5-5`, `claude-fable-5` and `claude-fable-5-1`, a switch did not fail the request in either `prefix_mismatch_behavior` mode, `"error"` or `"drop_block"`: a block that the current model couldn't read was dropped rather than rejected.